**Q: Is `relay authenticated` telling me the setup token worked? I spotted it in the tunnel client's log on our Claude Enterprise MCP tunnel and wasn't sure which credential it refers to.**

It refers to the other token. A `relay authenticated` line means that Anthropic accepted the connect token. The setup token is a separate credential that lets its holder add or revoke a certificate authority (CA) on the tunnel. A running install doesn't need it, and you should revoke it as soon as setup passes.

That meaning is why `relay authenticated` is the string to search for when you verify the tunnel after routing it through your network's HTTP forward proxy. Look in the tunnel client's log on either Helm or Docker Compose, and check that the lines list your route names.